**Q: I removed a customer's EFS eligibility mark. How can I confirm it took effect, and how long should I wait?**

Retrieve the customer's user profile and look at `programs.efs`, the Enterprise Frontier Safeguards (EFS) status field on Claude Platform. In C# and Go it is named `Programs.Efs`. The field usually becomes `null` within seconds. Some SDK languages show the empty value differently:

| Language | Empty value |
|---|---|
| Python, Rust | `None` |
| Ruby | `nil` |
| Java | `Optional.empty()` |

A field that still holds a value after 10 minutes means some features might remain in effect, so contact your Anthropic account team. Separately, the value can persist or return if Anthropic also approved the customer's own EFS application.